**Q: The `claude-api` skill seems to have two commands with "migrate" in the name. Which do I run?**

That depends on the problem, because they do different jobs.

```text
/claude-api migrate
/claude-api preserved-thinking-migration
```

Run `migrate` when you're switching to a newer Claude model. It guides you step by step and covers both breaking changes and shifts in behavior.

Run `preserved-thinking-migration` when the concern is conversation history. Some edits to history invalidate `thinking` blocks, and this subcommand finds those edits, measures them, and fixes them.

Both are subcommands of the `claude-api` skill, the open-source Agent Skill for building on the Claude API that ships with Claude Code, and both belong to its Messages API material.